**For a single run I'd like to try another system prompt on my Claude Managed Agents code reviewer. Do I have to make a second agent, or edit the one everyone shares?**

Neither is necessary. `model`, `system` and `tools` are set on the agent object, which in the TypeScript SDK you create with `client.beta.agents.create`. A session can override those settings by using the `agent_with_overrides` form of its `agent` field in `client.beta.sessions.create`.

The override applies to that session only, so other sessions started from your reviewer still get the agent's own system prompt. The same form covers a one-off change of `model` or `tools`. The agent must already exist before you start the session.